Before term starts, a school's technology coordinator has a checklist: invite the new staff, decide what each role may do, set up single sign-on, and choose which kinds of files people can attach to boards. She is an admin of the school's library in Padlet.

The Padlet connector for Claude includes a set of capabilities for school and team library admins. It manages membership and invitations, along with per-role permissions. It handles SSO (single sign-on) configuration, covering both OAuth providers and SAML. Approved email domains, content safety, and allowed attachment types are in the set as well.

That list matches every item on her checklist. One step deserves care: removing an approved domain or an invitation is irreversible, so the assistant confirms with the user before going ahead.